Extra skills should stay out of a routing chain unless an explicit need calls for them. That rule governs how Claude assembles skills in the Zoom plugin from Anthropic's knowledge-work-plugins GitHub repository, where a query may be served by several skills in sequence. A request with no need for live audio, video or transcript ingestion, for example, gives no reason to include `zoom-rtms`. The instruction to keep the chain minimal is the fifth sequencing step in the plugin's Query Routing Playbook.